A freight forwarder's assistant starts on domestic shipments. If the customer mentions a border crossing, the developer wants to hand it a tariff-lookup tool without discarding the routing analysis so far. The model is Claude Fable 5.2.

Preserved thinking makes the method matter. The Claude API compares the system prompt, tools and earlier messages with what each `thinking` block's `signature` recorded, so a regular tool must never be appended mid-conversation. A deferred tool that nothing has referenced yet lies outside that compared prefix, which makes appending it safe.

On the turn the lookup is needed, the code appends its definition to `tools` with `defer_loading: true`. It then announces the tool with a `tool_addition` block in an appended `role: "system"` message, placed after a user message, using the beta `mid-conversation-tool-changes-2026-07-01`.